# Troubleshooting Claude Code: surprises after the February 2026 updates

Run `claude --version` first, then match the symptom. Each entry reports what the named release changed.

**Background agents kept working after I pressed ESC.**
This was intended from 2.1.47 (February 18, 2026). ESC cancelled the main thread and left background agents alive. To kill all of them, the release designated `ctrl+f` in place of the earlier double ESC.

**My config backup files vanished from my home directory.**
Look in `~/.claude/backups/`. Version 2.1.47 relocated config backups there from the home directory root to cut down on clutter.

**Claude Code will not launch from inside a Claude Code session.**
Release 2.1.41 (February 13, 2026) put in a guard against launching Claude Code inside another Claude Code session. Start the second instance outside the first.

**I need a native binary for a Windows ARM64 machine.**
Native win32-arm64 binary support also came in 2.1.41.

**A write to `.claude/skills` failed in sandbox mode.**
Version 2.1.38 (February 10, 2026) blocked writes to that directory in sandbox mode. It also tightened the parsing of heredoc delimiters, the markers that open and close inline text in a shell command, to prevent command smuggling.

**All I see is "Connection error".**
That generic text was replaced in 2.1.33 (February 6, 2026), after which API connection failures named their specific cause, for example ECONNREFUSED or an SSL error.

**An error about managed settings appeared.**
Starting with 2.1.33, errors from invalid managed settings were surfaced. The message means that the managed settings in effect are invalid.